# Design note: turning Chrome integration on by default in Claude Code

## Purpose

Chrome integration links a Claude Code session with the browser through Claude in Chrome. Passing `--chrome` on every launch is repetitive for someone who uses it daily, and `claudeInChromeDefaultEnabled` stores that choice. When it is `true`, each interactive CLI session begins with the integration on, just as the flag would arrange. Out of the box the key has no value, which means the integration is off and Claude Code may still offer to set it up.

## How the key gets written

Hand editing is one option:

```json
{
  "claudeInChromeDefaultEnabled": true
}
```

That JSON goes in `~/.claude.json`, since `settings.json` has no effect for this key. Three interactive paths lead to the same key:

- the `/chrome` command, when you turn Chrome on by default there
- your answer to the "Claude in Chrome extension detected" dialog
- the `/config` entry **Claude in Chrome enabled by default**

A person who never edited the file may therefore find the key already set.

## Sessions started by `claude remote-control`

The setting isn't confined to sessions that you type `claude` to open. If you run `claude remote-control` and it starts a session for one of your project threads, that session follows the key too. The exception is `bypassPermissions` mode, in which such a session doesn't follow the key.